Provisioning automation, as an IAM policy document for Claude Platform on AWS, is one Allow statement listing five workspace actions on all resources:

```json
{
  "Version": "2012-10-17",
  "Statement": [
    {
      "Effect": "Allow",
      "Action": [
        "aws-external-anthropic:CreateWorkspace",
        "aws-external-anthropic:GetWorkspace",
        "aws-external-anthropic:ListWorkspaces",
        "aws-external-anthropic:UpdateWorkspace",
        "aws-external-anthropic:ArchiveWorkspace"
      ],
      "Resource": "*"
    }
  ]
}
```

Attached to a CI/CD role, it permits creating and managing workspaces and includes no inference actions. The resource is `"*"` rather than a workspace ARN because `CreateWorkspace` and `ListWorkspaces` operate at the account level.